**Reference: Business Tools Claude Duet Connects To**

Anthropic's proactive agent app, Claude Duet, reaches outside tools through the Claude Marketplace, and it can use the over 6,000 connectors and plugins offered there. Anthropic's introduction to the app gave the following examples, grouped here by business function.

**Communication.** In Gmail and Slack, Claude Duet can find messages the user has missed and help write replies.

**Billing and payroll.** It can look in Intuit QuickBooks or Stripe for unpaid invoices and draft reminders about them. In Gusto, it can prepare and run payroll with hours, bonuses, and reimbursements filled in.

**Hiring.** It can draft a job posting for LinkedIn. The posting goes up once the user edits and approves it.

**Agreements.** With Docusign, Claude Duet can help prepare agreements and send them out for review and signature.

**Sales.** The contact and deal history stored in HubSpot can serve as the basis for follow-up emails that Claude Duet drafts.

**Marketing.** In Canva, it can turn a product launch into a social campaign.

**Online retail.** Claude Duet can set up, design, and manage a user's Shopify store. Anthropic also described a richer visual editor as "coming soon," one that will let users design their storefront and preview it before anything goes live.

The examples differ in how far Claude Duet carries the work. The invoice reminders and HubSpot follow-ups are drafting tasks, while the Gusto example includes running the payroll and the Docusign example includes sending the agreement.